**`read_sensitivity_labels_observed` and `mail_sensitivity_label_checked`**

These two lines appear in `mcp-server-office365-builtin.log`, the log of Claude Desktop's local Microsoft 365 connector. `read_sensitivity_labels_observed` is for files, and `mail_sensitivity_label_checked` is for email. Each has `observedLabelIds`, which an administrator compares with the configured `sensitivityLabels` list of blocked Microsoft Purview labels when Claude reads content that should be blocked. The step before that comparison is to look in `main.log` for a line naming the list's field as it was spelled.